Tomás, a warehouse trainer, has a long procedures manual and wants all of it inside a plugin skill, written as friendly notes to his staff.

The create-cowork-plugin skill in Anthropic's knowledge-work-plugins repository steers Claude toward a different shape, called progressive disclosure. The SKILL.md body stays lean, under 3,000 words, and detailed content such as the manual's finer points goes in `references/`. The description in the frontmatter must be in the third person and contain specific trigger phrases, the kind a user would say. The body is not a message to the user: it consists of instructions for Claude, written as directives about what to do. The skill's best practices illustrate the verb-first style with "Parse the config file," as opposed to "You should parse the config file."